**There's a `container` object in my paused response. I've been ignoring it. Does it matter?**

It matters if Claude has written files during the turn. On the Claude API, responses that use the code execution tool include a `container`. When such a response stops with `pause_turn`, meaning the server-side tool loop was paused on a long-running turn, send that container's ID back in the continuation request. Leave it out and the continuation runs in a new container, so files produced earlier in the turn are lost. The container ID goes along with the other parts of a continuation: the paused response passed back as-is and the same tools as before.